The Video SDK macOS 5-Minute Preflight Runbook is a checklist file in the Zoom plugin for Claude, a partner-built plugin kept in Anthropic's knowledge-work-plugins repository on GitHub. Inside the plugin it sits at `skills/video-sdk/macos/RUNBOOK.md`. Its opening instruction is "Use this before deep debugging." The checks it contains apply to an integration that uses Zoom's Video SDK on macOS, and they are meant to come ahead of any longer investigation of a fault.